**Q: Prompt's cleaned up. Good to start logging results for my Claude API cost search?**

One check remains: the request configuration. Legacy request parameters corrupt later comparisons just as dated prompt text does, so the audit at the start of a cost-reduction search covers both.

Go through the parameters your app sends and compare them with the current Claude API surface before recording any measurement you plan to keep. Thinking configuration shows why this matters: one dated form was rejected outright on every current model, and another ran everywhere while inflating cost. Numbers logged before the check may reflect leftover configuration instead of the model or effort level under test.